A developer who wants to try a second design without losing the first, back out an edit that broke working code, or experiment with variations of a feature needs a quick route back to an earlier state. Claude Code provides that route by recording a restore point each time you send a prompt that starts a turn, covering changes made with Claude's file editing tools. These restore points are called checkpoints, and the `/rewind` command (alias `/undo`) opens the menu where you pick one.